Mistakes in most of a bucket policy, or in the daily inventory reports' configuration, can go unnoticed when you connect an Amazon S3 bucket built with your own tooling to Enterprise Frontier Safeguards (beta) customer-owned storage. Copy both from the CloudFormation template and verify them against it by hand. The Claude Console's automated check reads just the two policy statements that refuse other setups' roles and skips the S3 Inventory configurations, so they can differ from the template even after a passing **Test setup**.